Thirty employees are joining an internal hackathon on Saturday, and the Admin of the company's Claude Console organization won't be around to click approve for each one. She wants them working as soon as they sign up.

The fit is the "Approve automatically" mode of organization discovery, the Console feature that lets people find and join an organization with a business email address. In this mode, people are added to the organization immediately when they ask to join, and they can access the workspaces and resources their role permits right away.

She sets it on the Security page: with the domain's Discoverable toggle on, she finds New member approval under User provisioning and chooses "Approve automatically." No admin reviews the requests in this mode. Discovery isn't available if single sign-on (SSO) is enabled.